Switching an organization's costing method in TRES Finance, for example from FIFO to LIFO, reaches every future cost basis calculation and makes a recalculation necessary. Because of that, Claude is told to get the user's confirmation every time before executing the update. A second question follows a successful change: does the user want the recalculation triggered? Both prompts are required by tres-cost-basis, a skill in the TRES Finance Claude Code plugin.